Defense.com Threat Analysis is a Claude plugin for querying a Defense.com portal, and it also includes interactive security training sessions. Four tools in its list relate to running such a session: `start_training_session`, `submit_training_answer`, `get_training_hint` and `get_training_session_status`. Their names correspond to beginning a session, giving an answer, asking for a hint and checking the status of the session.